**A user comes back after seven minutes. Do I compare timestamps and start a new Claude message thread, or try the old one?**

Try the old one. A message thread, the Messages API beta (header `message-threads-2026-08-12`) that briefly holds a conversation on the server, is expected to last about 5 minutes after the last stored response, but it may live longer or end earlier. Tracking the clock is unnecessary. Send the continue request with `previous_message_id` as usual. If the API answers with a 404 error and the code `thread_not_found`, replay: send the full conversation, `system` and `tools` in a new create request, then continue from that response's `id`.